**If a tool returned something other than text during a local session, will I see it in the Claude Compliance API transcript?**

No. A `tool_result` block from the local session messages endpoint holds text only. Its fields include `name` (the tool that produced the result), `tool_use_id` (the `tool_use` block it responds to, or null), `is_error` (true when the tool reported an error) and `content`, an array of text items. Non-text items are omitted; the block signals this by setting `truncated` to true and including an in-band item-count marker.

The same flag is true when text items were shortened. For shortened text, request the server maximum of approximately 1 MiB per item:

```
GET /v1/compliance/apps/sessions/local/{local_session_id}/messages?tool_result_max_bytes=-1
```